**Q: I want to resolve a Sentry issue and hand it to a team in one API call. What does the update look like, and where do I find the team's identifier?**

According to the `sentry-api` skill reference in Anthropic's claude-tag-plugins repository, an issue is updated with `PUT /api/0/organizations/{org}/issues/{issue_id}/`. The body can set `status` to `resolved`, `resolvedInNextRelease`, `unresolved` or `ignored`, and can include a `statusDetails` object. The `assignedTo` field takes either a user email or `team:<team_id>`. The body can also set four booleans: `hasSeen`, `isBookmarked`, `isSubscribed` and `isPublic`.

For your case the body is:

```json
{"status": "resolved", "assignedTo": "team:<team_id>"}
```

The team id is numeric, and it comes from `GET /api/0/organizations/{org}/teams/`.